**My Claude Managed Agents assistant is meant to be general-purpose, so I figured it should have web access just in case. Should I turn on search and fetch?**

No, leave both off for a general-purpose or open-ended agent. Enable `web_fetch` or `web_search` only when the job, as described, needs the web. If you are building the agent for someone else, tell them how to switch the tools on.

Both tools belong to the agent toolset, `agent_toolset_20260401`, and each is controlled by the `enabled` flag in its `configs` entry. With the Ruby SDK, this is the `tools` value for `client.beta.agents.create` with both off:

```ruby
tools = [
  {
    type: "agent_toolset_20260401",
    default_config: {permission_policy: {type: "auto"}},
    configs: [
      {name: "web_fetch", enabled: false},
      {name: "web_search", enabled: false}
    ]
  }
]
```

For an agent whose task does call for the web, change the relevant entry to `enabled: true`.